**How many times can Claude Code hit the API for one failing call?**

As of Claude Code 2.1.286, a failing model call sends at most 14 requests when the retry settings are left at their defaults. That release of Anthropic's terminal coding tool changed how failed API requests are retried, so that a single limit now covers a whole model call. The 14 is therefore a ceiling on requests for one call. It is stated for the default retry settings only, so it should not be assumed for a setup where those settings have been changed.